**If I type "how's my pipeline?" into Claude with Anthropic's Small Business plugin, the lead-triage skill is supposed to jump straight to a ranked list of leads to call, right?**

No. The lead-triage skill treats a bare "pipeline" request as ambiguous, because you may want deal-stage totals and not a scored call list. Its gotchas file shows running full scoring and returning a 12-lead ranked list as the bad response. The skill tells Claude to ask first which of the two you mean:

```
User: "how's my pipeline?"
Claude: "Quick pipeline overview (deal stages + total value) or prioritized
         call list for today?"
```

The overview covers deal stages plus total value, while the other option is a prioritized list of calls for today.